**Monitoring and discarding spare Claude Code processes**

An application holding a spare from `prewarm()` (alpha, TypeScript Agent SDK v0.3.282 or later) has to notice when the process ends and be able to shut it down. A spare that ends while still unclaimed needs a replacement. Terminating one yourself before any claim throws it away and makes `claimed`, the promise reporting claim acceptance, reject. On `SpareProcess`, termination is `close()`, and the promise that settles on exit, claimed or not, is `exited`:

```typescript
async function discardSpare(spare: SpareProcess) {
  spare.claimed.catch(() => {}); // rejects when closed before a claim
  spare.close();
  await spare.exited;
}
```